Directing human attention to where it matters most is the goal behind using AI-automated review systems, which let organizations scale their oversight of coding agents. Scaling human-agent oversight in this way ranks second among four priorities recommended for 2026, after multi-agent coordination. Anthropic makes the recommendation in its 2026 Agentic Coding Trends Report, addressed to organizations planning the year.